When a single person works with a single agent on a single machine, colleagues cannot see what the agent produces, there is no approval workflow, and nobody else can join in to iterate. Most agent interactions take this one-to-one form, and it is the second of two problems that Anthropic's case study says Notion faced. The earlier problem for Notion was making its users' accumulated knowledge easy to find across meeting notes, project docs, process guides and product specs.